**Q: My `spawn-runner` hook is slow. Can I just set `--hook-timeout 120` on the Claude Code self-hosted orchestrator? And how many hooks run at once?**

Only if you also raise `--expected-spawn-seconds`. `--hook-timeout <sec>` (default `60`) terminates the hook's process tree after that many seconds, and the timeout plus a 5-second kill grace must stay below `--expected-spawn-seconds`, the expected time for a new runner to register. The orchestrator enforces that rule at startup. With a 120-second timeout the sum is 125, which exceeds the default of 120.

Parallelism comes from `--hook-concurrency <n>`, default `4`. That number limits two things: how many `spawn-runner` hooks run in parallel and how many spawn requests the orchestrator claims per poll. Self-hosted environments are in public beta on Team and Enterprise plans.